If every Claude Code request through an LLM gateway fails with a `400` that rejects a tool's input schema or its `pattern`, check whether the version is v2.1.265, v2.1.266 or v2.1.267. Moving to v2.1.268 or later resolves it, and so does turning artifacts off while staying on the older build, since the tool and schema then leave the request. The cause was a regular expression using `\p{...}` Unicode character classes, which the Anthropic API accepts but gateways or upstreams validating patterns with their own regex engine refuse. A gradual rollout on those versions had placed it in the Artifact tool schema.